An agent that sometimes waits more than five minutes between turns can either use the 1-hour prompt cache or send small refreshes that stop the 5-minute cache from expiring. The better option depends on the model and the pause pattern. Anthropic's measurements point Claude Opus 5 and Claude Sonnet 5 users to the 1-hour duration. Claude Opus 5.5 was different: refreshing was cheaper when pauses preceded 5% or 10% of turns, and dearer when every turn followed a wait of at least 6 minutes. These refreshes, measured with `max_tokens: 1`, are known as keep-alive requests.